**Q: What constraints can I put on text, number and yes/no fields in an MCP elicitation form? Which string formats work?**

In the 2026-07-28 Model Context Protocol (MCP) specification, form mode elicitation describes fields in `requestedSchema`. A string property can use `title`, `description`, `minLength`, `maxLength`, `format` and `default`, and the supported formats are `email`, `uri`, `date` and `date-time`. A numeric property has `"type": "number"` or `"integer"` and can set `minimum`, `maximum` and `default`. A yes/no field has `"type": "boolean"` with `title`, `description` and `default`. A number property looks like this:

```json
{
  "type": "number",
  "title": "Display Name",
  "description": "Description text",
  "minimum": 0,
  "maximum": 100,
  "default": 50
}
```